The example OAuth callback `handleOAuthCallback` in the Zoom plugin's Authorization Patterns reference handles the token response after exchanging a code. It reads `access_token`, `refresh_token`, `scope` and `expires_in` from the response data. It then saves the access token, the refresh token, the scope for later permission checks, and an expiry time computed as `Date.now() + (expires_in * 1000)`.

```javascript
const { access_token, refresh_token, scope, expires_in } = response.data;

await saveTokenToDatabase({
  accessToken: access_token,
  refreshToken: refresh_token,
  scope: scope,
  expiresAt: Date.now() + (expires_in * 1000)
});
```